Apply, accept, set up: that is the sequence on Claude Platform for an organization seeking this Zero Data Retention beta for itself. The application is needed when the offering is absent from the Claude Console's Programs page at platform.claude.com/settings/programs. Acceptance of the terms happens on that page, is done by an Organization Admin, and waits until Anthropic has confirmed eligibility. Setup follows the guide for the organization's platform. The entry to look for on the page is **Enterprise Frontier Safeguards** (EFS).